**`classic.SessionStart` with `source: 'clear'` in mod tests**

`classic.SessionStart` with `source: 'clear'` is the event that follows `/clear`, and a Claude Code mod test fires it to check what the mod does next. Each test already begins with every `$.state` value at its default, which matches how `/clear` leaves them. The test therefore skips `session.start`, fires this event, and checks what the mod draws.

```typescript
on('classic.SessionStart', () => ({}))
await $.classic.SessionStart({ source: 'clear' })
```